A security engineer has let Claude Code's sandbox reach every host under her company's domain through one broad wildcard. One of those hosts should stay off limits, and she would rather not replace the wildcard with a long list of individual names.

Claude Code 2.1.113 added a setting for this situation:

```
sandbox.network.deniedDomains
```

It blocks specific domains even when a broader `allowedDomains` wildcard would otherwise permit them. The `allowedDomains` list says what the sandbox may reach, and the deny setting carves exceptions out of it, so a domain that matches both is blocked.

She leaves her wildcard in `allowedDomains` unchanged and adds the one restricted host to `sandbox.network.deniedDomains`. Her installation must be on 2.1.113 or later for the setting to exist.